A veterinary practice-management vendor has been asked by its parent company to move its AI workloads from Amazon to Microsoft's cloud. The team's appointment summaries depend on Claude answering in JSON of a fixed shape, and the lead wonders whether that behavior survives the move or needs a fallback parser.

The feature in question is structured outputs, where Claude's response follows a JSON schema that you supply. Its status is stable on Microsoft Foundry, just as it is on Amazon Bedrock. The full set of platforms where it is stable is the Claude API, Amazon Bedrock, Amazon Bedrock (bedrock-runtime), Claude Platform on AWS, Claude Models on Google Cloud in both the Anthropic managed and Google managed forms, and Microsoft Foundry. The vendor can keep the schema-based design on Foundry, provided the Claude model it calls is one that supports structured outputs.